**Test connection and in-app Google sign-in in Claude Desktop on 3P**

The **Test connection** button in the configuration window of Claude Desktop on 3P can't check in-app Google sign-in for Claude Models on Google Cloud (Anthropic managed), the Claude API operated by Anthropic and billed through Google Cloud. For that method, which needs version 19.28495.1 or later, click **Apply Changes** and **Save & Restart**. When the app has restarted, click **Sign in with Google Cloud**, finish signing in and send a message. A reply from Claude shows that the connection works.